**Q:** New to Claude Tag. What happens if Claude already sends a header that my `bearer` credential also defines? Do both go out?

**A:** The credential's version replaces Claude's. A `bearer` credential in the Claude Tag API (beta, Claude Enterprise only) adds HTTP headers to Claude's request and overwrites any header of the same name. You define them in `headers`, a list of objects that each need a `name` and a secret `value`:

```json
{
  "type": "bearer",
  "headers": [
    {"name": "Authorization", "value": "Bearer YOUR_TOKEN"}
  ]
}
```

Write `value` out in full, scheme included, as in `Bearer YOUR_TOKEN`. It can't begin or end with a space, so trim pasted tokens.